# How to review automation before moving to Claude Code 2.1.346

Scripts that call Claude Code depend on exit statuses and command output, and version 2.1.346 changed several of them. These steps cover each one.

1. **Check how you treat the exit status of `claude -p`.** With text or JSON output, it now exits with status 1 when a skill or custom command can't build its prompt, for example because its shell command failed. Earlier it exited with 0 in that case, so a step that passed before may now fail.

2. **Recognize status 126 after an npm 12 install.** If npm skips Claude Code's install script, `claude` exits with status 126, and the error message gives the command that fixes the problem.

3. **Find scripts that read `claude mcp get`.** This command for MCP servers now hides secret header and environment values, such as `Authorization` tokens. A script that reads one receives `[REDACTED]`.

4. **Revisit plugin validation.** `claude plugin validate` reports files in a plugin's `bin/` folder as a note where it used to give a warning, so `--strict` no longer fails on them.

5. **Read the output of plugin removal.** `claude plugin uninstall` and `/plugin` now warn when a plugin's saved options or secrets may not have been deleted, and they say what to do next.

6. **Check alerts built on traces.** OpenTelemetry spans, the records that make up a trace, now give failed turns the status error, and they carry `error.type`, request settings and tool names. Anthropic's changelog says to check dashboards and alerts that count that status.